Adding a beta only to the retry is not enough when you want a refused Claude request billed at the lower rate on a second model. The opt-in has to be present on the first request as well as on the follow-up. With the Python SDK, both calls go through `client.beta.messages.create` and both carry this argument:

```python
betas=["fallback-credit-2026-07-01"]
```

That string is the beta for fallback credit, a Messages API feature that is still in beta.